**Q: I generated a token with `claude setup-token` and passed it as `CLAUDE_CODE_OAUTH_TOKEN`. That's not an API key, so why is the structured `/usage` data still missing in my TypeScript Agent SDK session?**

That token doesn't qualify by default, because it carries only the `user:inference` scope.

The `usage_report` field, a structured copy of the `/usage` report on the assistant message, requires Agent SDK v0.3.273 or later. Claude Code attaches it only when the session authenticates with a claude.ai credential, that credential shows a known plan type or carries the `user:profile` scope, and the account isn't on usage-based billing.

Your session still receives the report as text in `message.content`, so read it from there when `usage_report` is absent.